Losing a bid does less harm than winning one the organization cannot carry out, since poor delivery hurts the past performance record on which later awards depend. For a small organization, one bad record closes a lot of doors. A bidder therefore needs to ask whether staff are available, whether cash will last through a reimbursement-based award, whether admin capacity can bear the reporting, and whether the work is within geographic reach. This is the reasoning behind the capacity check in the go/no-go reference of the grant-rfp-writer skill in Anthropic's Small Business plugin.